**A member's data export on Claude Team or Enterprise**

A member's data export on a Claude Team or Enterprise plan, available once an owner turns on "Allow members to export their own data", includes the member's own chats and links to the artifacts they own. It does not include the contents of files they uploaded. The artifact links depend on access, and a member who leaves the organization may not be able to open them.